The beta headers `message-threads-2026-08-12` and `compact-2026-01-12`, together with the `compact_20260112` edit, enable threshold compaction (automatic summarization at a token trigger) on a Claude message thread. All of them go on every request of the thread, beginning with the create request. They are fixed fields, so their values, including `trigger`, must not change. While input stays below the trigger, the thread behaves as usual.